Missing turns in a displayed conversation point to the eval runner, specifically to the code that writes its traces. The same wrong format can also merge an exchange into a single blob or leave tool calls as raw JSON text in the Transcripts tab of the claude-api skill's full eval viewer. The remedy is to repair that trace writer and build the report again. A lint-only pass over the traces, with no report rendered, is available as `build-report.mjs <flow> --check`.